Hannah's Model Context Protocol (MCP) client has a Stop button for long document translations. Her code was written for the `2025-11-25` design of tasks, where the reply to `tasks/cancel` was a task describing its state right after the cancellation attempt, and the button's label was updated from that reply.

The MCP Tasks Extension (SEP-2663, created 2026-04-27) reduces `tasks/cancel` to an acknowledgment. In many applications cancellation is asynchronous: a separate worker decides whether and when to honor it. The returned task would often just repeat what the next `tasks/get` shows, while forcing the server into a synchronous read. The request is a signal rather than a state query.

For the extension, Hannah updates the label from `tasks/get`, the polling method used for all other state observation. SEP-2663 is Final and historical, and the current specification takes precedence.